**`status.type` on a Claude Academy enrollment**

`status.type` tells how far a member got in a Claude Academy course, as reported by the Admin API. It has these values:

- `enrolled`: the member enrolled and hasn't started a lesson or taken a quiz on Claude Academy.
- `in_progress`: the member started a lesson or took a quiz.
- `completed`: the member completed the course, and this status is final.
- `withdrawn`: the member withdrew from the course.

Anthropic can add statuses. Treat any value that your code doesn't recognize as not completed.